The brilliant new employee is Anthropic's comparison for current Claude models, including Claude 4.6 and later models and Claude Haiku 4.5: highly able, yet without context on your norms and workflows. More precise explanations therefore yield better results. A human check follows from the comparison, since a prompt that would confuse a colleague with minimal context on the task will also confuse Claude. When the order or completeness of steps matters, present them sequentially in a numbered list or bullet points.